A finance director reviewing the budget sees that a large team does nothing but first-round screening calls. She wants to know whether any company has kept its screening volume steady with fewer people, and what that did to the books.

Legal Soft is the example in Anthropic's case study on micro1, a recruiting company that conducts AI interviews with Claude. Legal Soft previously needed 33 staff members just to handle screening interviews. By implementing micro1, it streamlined its interviewing team from 33 to 12 while maintaining 10,000 monthly candidate screenings, which the case study also expressed as 64% less staff time. Two financial results followed, according to the case study: Legal Soft's EBITDA margins (earnings before interest, taxes, depreciation and amortization, as a share of revenue) improved by 30%, and it saved over $400,000 annually in recruitment costs.